**What a Claude Tag weekly status routine does**

A weekly status routine in Claude Tag is scheduled work that Claude carries out in a team's channel, with the team's tracker connected. It covers the labor behind a status report: collecting the decisions recorded in the week's channel threads, collecting the open items held in the tracker, and checking the threads against the tracker. Claude does this gathering on the routine's schedule and posts the result in the channel as a draft.